**A reset app that forgets the company's settings**

A help desk technician at an engineering firm notices that an employee who deleted Claude Desktop's app data to clear a glitch is no longer running on the company's settings. Nothing changed on the administrators' side.

This is expected when an organization relies on the Enterprise Admin Console alone. Claude Desktop applies the console's settings on the device and stores the sign-in in the user's own application data directory, so the console by itself doesn't keep a device on the organization's settings. A user can stop using them by, for example, signing out, deleting the app data, or setting up their own inference provider in the app.

Controls that still apply afterward come from elsewhere: `forceLoginOrgUUID` in a machine-level managed profile (Claude Desktop 2.37337.0 or later), network controls at the firewall or secure web gateway, and the inference provider's access policies.